**Q: I'm new to this. My plugin is a folder with a few skills in it. Do I zip it up or send the files separately when creating it through the Claude Plugins API?**

Either works with Create Plugin (`POST /v1/organizations/plugins`, for Claude Enterprise organizations without HIPAA readiness enabled). You can send a single `.zip` or `.plugin` archive containing everything. Alternatively, send one multipart part per file and set each part's filename to that file's path inside the Plugin, for example `skills/review-pr/SKILL.md`. In both cases the parts are named `files[]`.

Whichever form you choose, the upload must include the manifest, the file that supplies the Plugin's name and description, at `.claude-plugin/plugin.json`.